**Briefing: call identifiers and migration in Zoom Phone integrations**

*Subject.* This briefing covers the data-handling guidance in the Zoom Phone 5-Minute Preflight Runbook, part of the phone skill in the partner-built Zoom plugin in Anthropic's knowledge-work-plugins repository.

*Identifiers to store.* The runbook names three identifiers and assigns them to two purposes. An integration should persist `call_id` for real-time events. For post-call lookup, it should persist both `call_history_uuid` and `call_element_id`.

*Duplicate deliveries.* The runbook tells developers to keep idempotency logic for duplicate event deliveries. Idempotency means that processing the same event a second time has no additional effect.

*Migration posture.* Under this heading the runbook sets three expectations. New features should not be built on legacy v1 call logs. Webhook consumers, the code that receives and processes webhook events, should be ready for `call_element` event names and fields. A field-mapping adapter should exist for the old and new payload shapes.

*The failure to watch for.* The runbook's fast decision tree includes one symptom tied to migration: a data pipeline that breaks after an endpoint or event upgrade. The cause it gives is missing v2/v3 field mapping. A team that sees its pipeline fail right after such an upgrade can start by checking whether the field-mapping adapter exists and whether it handles both the old and the new payload shape.